**Before I flip on data sharing to get Claude Opus 5.6 working on Google Cloud, what am I actually agreeing to? Is it only a formality?**

It has a real effect. On Claude Models on Google Cloud (Google managed), the offering that Google operates in Agent Platform, enabling data sharing for Claude Opus 5.6 means Anthropic gets access to the prompts you send to that model and to the responses it returns.

Should you need zero data retention, don't turn the setting on. Leave it off and get in touch with your account team at either Google Cloud or Anthropic. Projects approved for zero data retention with Claude Opus 5.6 are exempt from the 403 error that the model otherwise returns while data sharing is off.